# How to get page-level citations from a PDF with the Claude API (Python)

Citations let Claude tie its statements to passages in a document you send. These steps turn them on for a PDF.

**1. Start from a PDF document block.** A document block is the part of a message that carries a file. For a PDF, its `source` has type `base64`, media type `application/pdf`, and the file content in `data`.

**2. Add two fields.** Set `title` to a readable name for the document. Set `citations` to `{"enabled": True}`, which instructs Claude to keep track of where it finds information. Both fields sit beside `source`, at the top level of the block:

```python
{
    "type": "document",
    "source": {
        "type": "base64",
        "media_type": "application/pdf",
        "data": file_bytes,
    },
    "title": "earth.pdf",
    "citations": { "enabled": True }
}
```

**3. Prepare for a richer response.** Once citations are on, the reply is structured data with citation details attached to each claim. Code written for simple text has to account for that extra structure.

**4. Read the supporting passage.** The `cited_text` field of a citation holds the exact words from your PDF that back up what Claude said.

**5. Locate the passage.** Two fields give its position in the PDF: `start_page_number` is where the cited text begins, and `end_page_number` is where it finishes. A user who wants to confirm a statement about Earth's atmosphere can open `earth.pdf` at those pages and find the quoted words.